A game studio generates quest descriptions with `claude-fable-5-1`, and its level editor loads them from JSON with fixed keys. The tools programmer wants the replies to conform to that layout, and he also wants to know whether trying other Fable or Mythos models would take the option away.

Structured outputs fit the need: the request carries a JSON schema, and Claude's response follows it. The feature is supported on these Fable and Mythos models:

- Fable: `claude-fable-5-2`, `claude-fable-5-1`, `claude-fable-5`
- Mythos: `claude-mythos-5-2`, `claude-mythos-5-1`, `claude-mythos-5`, `claude-mythos-preview`

The studio's current model is on the list, and so is `claude-fable-5-2`. In the Anthropic Python SDK, the programmer puts one of these IDs in the `model` argument of `client.messages.parse()` and passes a Pydantic class describing a quest as `output_format`.